**Q: Got "Your Claude admin has disabled sending direct messages to Claude." Can I get around it by starting a group DM with a coworker?**

No, a group DM gets the same reply. The message means Claude Tag DMs are turned off organization-wide, and that setting covers group DMs as well as one-to-one DMs. Claude sends it when you DM it in Slack or mention it in a group DM. You have two options. Use a channel instead and mention `@Claude` there, or ask an Owner of your Claude organization to turn DMs back on.